# Code review: fetching the next page of Message Batches on Google Cloud

The script under review lists Message Batches through Google Cloud (Anthropic managed), using List Message Batches from the Claude API's beta reference. It has already fetched one page and stored the response's `first_id` in `FIRST_ID` and `last_id` in `LAST_ID`. The author wants the page that follows.

```bash
curl "https://claude.googleapis.com/v1/projects/$ANTHROPIC_GOOGLE_CLOUD_PROJECT/locations/global/workspaces/$ANTHROPIC_GOOGLE_CLOUD_WORKSPACE_ID/invoke/v1/messages/batches?before_id=$LAST_ID" \
    -H 'anthropic-version: 2026-10-21' \
    -H "Authorization: Bearer $(gcloud auth application-default print-access-token)"
```

**URL and authentication: approved.** On this platform the project and the workspace ID sit in the path, ahead of `/invoke/v1/messages/batches`, and the bearer token comes from `gcloud auth application-default print-access-token`.

**Cursor: change requested.** Both `before_id` and `after_id` are optional parameters that take an object ID as a pagination cursor, but they point in opposite directions. `before_id` asks for the page immediately preceding the object, which is not what the author wants. The next page comes from passing `last_id`, the final ID in the `data` list, as `after_id`:

```bash
curl "https://claude.googleapis.com/v1/projects/$ANTHROPIC_GOOGLE_CLOUD_PROJECT/locations/global/workspaces/$ANTHROPIC_GOOGLE_CLOUD_WORKSPACE_ID/invoke/v1/messages/batches?after_id=$LAST_ID" \
    -H 'anthropic-version: 2026-10-21' \
    -H "Authorization: Bearer $(gcloud auth application-default print-access-token)"
```

If the script later needs a step backward, that call should send `before_id=$FIRST_ID`.

**Error handling: change requested.** The script ignores failures. On an HTTP 400, it should print `error.details.error_code` from the response body, where this endpoint can report `organization_on_hold` or `claude_code_key_creator_not_member`. It should also tolerate the general HTTP errors that any Claude API method can return.